"The scope picker won't let me change anything," reports an engineer at a ferry operator. She is adding an MCP tunnel for a timetable agent in the Claude Console and started a new identity-provider sign-in rule from the same pop-up.

The locked value is expected. When you create a Workload Identity Federation rule from the Console's create-tunnel modal window, its `oauth_scope` is fixed to `workspace:manage_tunnels`. A federation rule governs the exchange of an identity provider's JWT for a short-lived Anthropic token, and its scope limits the endpoints that token reaches.

A token with `workspace:manage_tunnels` works with the MCP tunnels API. It can create, list, get and archive tunnels. It can register and archive CA certificates, and it can reveal and rotate the tunnel token. Requests outside that scope return HTTP 403, so sending Messages calls for a rule scoped to `workspace:inference` or `workspace:developer`.